Reporting on agents and queues in Zoom Contact Center draws on agent leg, status history and time sheet reports, plus historical queue, detail, queue's agents and agent-by-queue reports. Historical datasets exist as well, for outbound dialer performance, agent timecard, agent performance, flow performance, queue performance, disposition and engagement data. The Zoom plugin's OAuth reference `classic-scopes.md` (anthropics/knowledge-work-plugins repository) associates every one of these APIs with the same classic Zoom scope, `contact_center_report:read:admin`.